Guides at a kayak rental shop use an assistant that should check tide tables and boat availability. Both lookups already exist as tools on the shop's local Model Context Protocol (MCP) server. The developer would rather not write the code that forwards each of Claude's tool requests to the server and returns the answers.

The Anthropic TypeScript SDK covers this with `mcpTools()` and the beta `toolRunner()` method. `mcpTools()` wraps the listed tools, and the runner passes the model's inputs to the right tool and sends results back. With `mcpClient` already connected:

```typescript
import { mcpTools } from "@anthropic-ai/sdk/helpers/beta/mcp";

const { tools } = await mcpClient.listTools();
const finalMessage = await anthropic.beta.messages.toolRunner({
  model: "claude-opus-5-6",
  max_tokens: 1024,
  messages: [{ role: "user", content: "Use the available tools" }],
  tools: mcpTools(tools, mcpClient)
});
console.log(finalMessage.content);
```

Should a tool return a value that the Claude API doesn't support, the runner sends Claude a tool result with `is_error: true`.